Looking at a high estimate for an AI-assisted language port, a product director asks why it costs so much and what the money is paying for.

The README of Anthropic's Claude Code Migration Kit, which covers large-scale migrations with Claude Code, says to weigh the figure against what the spend buys. According to the README, most of the cost multiplier is the review topology, meaning the arrangement of reviews in the process. It also says that in the kit's testing, that is where the catches came from.

The director can check this claim in the kit's `RUN-NOTES.md`, which records receipts from the kit's own test runs. To judge the estimate, she reads it as the README recommends building it, as units of work × per-unit estimate, and sets that total beside the catches recorded in those notes.